**`billing_policy` and Anthropic Ruby SDK 2.10.0**

`billing_policy` is a request parameter for which the Anthropic Ruby SDK added beta support in version 2.10.0, released on 2026-11-17. The release added several error codes as well: `contract_spend_limit_reached` on messages, `user_profile_billing_not_authorized`, and codes for linked billing refusals. It also added webhook events for external key failure and for external key recovery.